An online shop lets an agent handle refund requests, but the owner wants to decide the large ones herself. Her developer's workaround is to end the run, email her, and start over with her answer pasted in.

Claude Managed Agents can hold the run open instead, with human review built as a custom tool. The Claude Cookbook's MongoDB Atlas fraud-review agent defines an `escalate` tool, and the application routes calls to it to a human resolver instead of a data handler. The session waits at its `requires_action` pause, and the verdict goes back as the tool result `{"human_decision": ...}`. In this shortened Python version, `call` is the `agent.custom_tool_use` event, `resolver` asks the person, and `send` posts a `user.custom_tool_result`:

```python
if call.name == "escalate":
    result = {"human_decision": resolver(call.input)}
else:
    result = handlers[call.name](call.input)
send(call.id, result)
```

The system prompt tells the agent when it must call `escalate`.